**Q: So You.com switched everything over to Claude, and that's why its revenue jumped?**

Not quite. Anthropic's customer story on You.com attributes the growth to something broader: offering all-in-one access to the latest and most powerful large language models (LLMs), with Claude included among them. The story says this access "helped fuel" the company's growth, with revenue up by 1000% "since January" at the time it was written. Claude is described as a key AI model for the platform, not the only one, and multi-model access is named as a contributor to the growth rather than its sole cause.